**Q: Raw responses plus betas, PHP, Claude API. Where does the betas value go if named arguments aren't accepted?**

It goes into the array with everything else, under the key `'betas'`. In the Claude API PHP SDK, `$client->beta->messages->raw` works the same way as `$client->messages->raw`: you pass one array of camelCase keys, you get the HTTP response back, and `parse()` turns it into the normal result.

```php
$response = $client->beta->messages->raw->create([
    'model' => 'claude-opus-5-6',
    'maxTokens' => 1024,
    'messages' => [['role' => 'user', 'content' => 'Hello']],
    'betas' => $betas,
]);

$message = $response->parse();
```

Here `$betas` holds the betas you want to use. Headers are available on `$response` through `getHeaderLine()`, and on an error they come from the exception's `$e->response`.